**Why is my federated token shorter-lived than the rule says?**

*My federation rule has `token_lifetime_seconds` at 3,600, so every Claude API token should last an hour. Mine expire sooner. Is this a bug?*

That is expected. In Workload Identity Federation, the Anthropic access token you get in exchange for your identity provider's JWT lasts for the smaller of two values. One is the rule's `token_lifetime_seconds`, which defaults to 3,600 seconds. The other is double the time the presented JWT has left. The result has a floor of 60 seconds.

For example, under your rule a JWT with 600 seconds remaining yields a 1,200-second token, and one with 10 seconds remaining yields a 60-second token. The JWT-based cap keeps the Anthropic token from outlasting the upstream identity by more than a small margin.